The `CLAUDE.md` file in the `anthropics/anthropic-sdk-typescript` repository contains a set of design rules titled "Rules every client library shares," which do not depend on the programming language. In those rules, a "helper" is hand-written public code built on the generated client. Anything a user can reach without passing through a private or internal name counts as public, whether or not it is documented. New things therefore begin private and become public only on purpose, when users need them.